# Worked example: finding the broken managed settings document

An administrator has deployed Claude Code managed settings, the organization's policy for its users, to a Mac. After an edit, `claude` exits with code 1 and prints:

```text
/Library/Application Support/ClaudeCode/managed-settings.json: Managed settings document could not be parsed as a JSON object; none of its settings are in effect. Fix or remove it.
```

**Step 1: read the prefix.** The text before the message identifies the source that failed. Here it is the path of `managed-settings.json`. The other possible prefixes are:

- the path of a drop-in file under `managed-settings.d`
- on macOS, the managed preferences profile, shown as `per-user managed preferences` or `device-level managed preferences`
- on Windows, `Registry: HKLM\SOFTWARE\Policies\ClaudeCode\Settings`

**Step 2: set aside the valid profile.** Suppose this Mac also receives a correct policy through a managed preferences profile. Claude Code still refuses to start. It fails closed by design, since a launch would run sessions without the controls held in the document it couldn't parse.

**Step 3: repair the named source.** The administrator corrects the file so that it parses as a JSON object, or removes it.

**A variation.** Had the trouble been a `managed-settings.d/` directory that exists but can't be listed, the output would differ. Claude Code would print `Managed settings drop-in directory could not be read:` and then the underlying error, in place of the parse message.